**Where shouldn't Managed Agents async tools be turned on?**

*We run Claude Managed Agents in a few different setups. Are there platforms or models where I should skip the option that lets the agent work while its tool calls are pending?*

That option is called async tools, and three platform or model conditions call for leaving it off:

1. You are on Amazon Bedrock.
2. You are on a self-hosted Claude Managed Agents server.
3. The model doesn't support async tools.

Read the second one carefully, because a self-hosted Claude Managed Agents server is a different thing from a self-hosted sandbox. The advice to leave async tools off names the server. For any setup that matches one of the three, create sessions without the `async_tools` field.